**Q: Mercado Pago plugin for Claude Code: does it do webhooks?**

It does, through a skill called mp-webhooks. That skill provides two things. One is a scaffold for a webhook receiver, meaning starter code for the part of an application that receives webhooks, and the scaffold is HMAC-validated. The other is diagnostics. The mp-webhooks skill is one of four that the Mercado Pago plugin's single agent routes to; the remaining three are mp-integrate, mp-test-setup and mp-review.